# Worked example: how the transcript grows in a zoom-tool conversation

This trace follows the `messages` list through a hand-written Messages API loop in Python, modeled on the Claude Cookbook's zoom tool notebook. The zoom tool takes pixel coordinates and returns that part of an image magnified. Suppose the question concerns a small annotation on one chart.

**Start: a single user message.** Its blocks appear in this order:

1. Text with the question.
2. A label giving the picture's width and height in pixels. One picture is called "The image"; several would be "Image 0", "Image 1" and so on.
3. The image, pre-resized by the `prepare_image` helper and sent as a base64 `image/png` block.
4. A closing note: "Pixel coordinates start at (0, 0) in the top-left corner, with x increasing to the right and y increasing downward. Use the zoom tool to examine small details like legends, axis labels, and closely spaced values."

**Response one: `stop_reason` is `pause_turn`.** A long turn was paused. The loop adds the content exactly as received and calls `client.messages.create` again, with no user message in between:

```python
messages.append({"role": "assistant", "content": response.content})
```

**Response two: two `tool_use` blocks.** Imagine that Claude asks for two regions at once. The assistant turn is recorded first, and each call gets its own result, matched through `block.id`. In this sketch `result` stands for the output of each zoom.

```python
messages.append({"role": "assistant", "content": response.content})
tool_results = []
for block in tool_calls:
    result = ...  # magnified crop for this call
    tool_results.append(
        {"type": "tool_result", "tool_use_id": block.id, "content": result}
    )
messages.append({"role": "user", "content": tool_results})
```

Both results share one user message, so this step adds two entries to `messages`: one assistant turn and one user turn.

**Response three: text and no tool calls.** The loop returns the text and ends.